The design step of `rfq-to-quote`, a skill in Anthropic's Claude for Manufacturing plugin, builds each line's estimating model by one of four geometry paths. C2 works from the drawing. B opens the model of a different prior part, applies the drawing's changes and saves a new document; the prior model is never overwritten, and B falls back to C2 if that model is unavailable. A works from text specs, marks every dimension `from_text`, and gives a ROM (rough order of magnitude) only, never a firm quote. C1 imports and reads a STEP file, generates nothing, and treats the import as unverified.